**Q: New to tool descriptions here. How should I tell Claude when a zoom tool is worth calling?**

The Claude Cookbook zoom-tool notebook does it in the Python function's docstring, which the Anthropic SDK's `@beta_tool` decorator uses, together with the signature, to build the tool's schema. The docstring covers three points. It says when to call the tool: "Use this whenever text, numbers, lines, or details are too small to read confidently in the full view." It explains what comes back: the region is cropped from the image's full-resolution original and scaled up to fill the image budget (the largest size within the image limits), so small elements become much easier to read. It also invites repeat calls: "Zoom again on the result for even finer detail."